Someone who finds a security issue in the Model Context Protocol (MCP) project escalates it at once to a Core Maintainer, with a Lead Maintainer as the second level. A person reporting a breach of the Code of Conduct also acts without delay but starts with a Community Moderator, and a Core Maintainer comes after that. Neither case has a timeline counted in business days: SEP-2148, the MCP Contributor Ladder created 2026-01-15, lists both as immediate in its escalation matrix.